Anthropic's clinical-note-extract skill, in the anthropics/healthcare repository, codes each clinical finding on three assertion axes named `presence`, `temporality` and `experiencer`. Its assertion-classes reference states that this model maps directly to SNOMED CT situation-with-explicit-context attributes. The three attributes it lists are 408729009 finding context, 408731000 temporal context and 408732007 subject relationship context.